Whether an archived workspace may appear on a Claude API telemetry destination's list depends on whether it is there already. An existing entry for an archived workspace can survive an update, so you can resend its `wrkspc_...` ID. Putting an archived workspace onto the list as a new entry is not possible. The rule applies to the `workspace_ids` array that defines the workspace list of the OpenTelemetry destination.